**Support runbook: first actions for Claude Code cloud credential tickets**

Ask the user for the full error text and match its opening words. For the first two messages, a hint saying that credentials are managed by this environment overrides the steps: the launching app owns the credential, so the user retries or contacts their administrator.

**`Google Cloud authentication failed`** (Google Cloud's Agent Platform)
Ask whether `CLAUDE_CODE_USE_ANTHROPIC_GOOGLE_CLOUD` is set. If it is, switch to the steps for Claude Models on Google Cloud (Anthropic managed). Otherwise check that the authenticating identity holds the required IAM roles and that the project has the model enabled.

**`Microsoft Foundry authentication failed`**
Have the user renew whichever credential they configured. An `ANTHROPIC_FOUNDRY_API_KEY` gets rotated, an `ANTHROPIC_FOUNDRY_AUTH_TOKEN` gets minted fresh, and `az login` lets the default Microsoft Entra credential chain sign in again. For a credential that is already current, review Azure RBAC to confirm the identity's access to the Foundry resource.

**`Could not load AWS credentials` or `Could not load Google Cloud credentials`**
The user runs the sign-in command for their provider and retries:

```bash
aws sso login --profile myprofile        # AWS
gcloud auth application-default login    # Google Cloud
```

**Detail reads `AWS default-chain credential resolve timed out`**
Here the AWS credential chain hung rather than failed, so test it directly. Run `aws sts get-caller-identity` in the user's shell with the `AWS_PROFILE` that Claude Code uses. If that command hangs too, the profile needs fixing, and a `credential_process` command that prompts interactively is a common cause. Advise the user to finish the sign-in step, such as `aws sso login --profile myprofile`, before they start Claude Code.